About 8, 12 and 15 words are the sentence lengths for student-facing math items in grades K–2, 3–5 and 6–8 respectively, with the 3–5 band also capped at one subordinate clause. In grades 9–12 the mathematics determines length. A sentence that exceeds its band is carrying something the mathematics didn't ask for, and the fix is to split it. These figures, along with the rules of one idea per sentence, actor first, present tense and no idioms, are instructions to Claude in Anthropic's `k12-check-for-understanding` skill.